# Code review: adding a tool list to an MCP Server Card

**Context.** A pull request extends a team's MCP Server Card, the static description of a remote Model Context Protocol server defined by SEP-2127 (created 2026-01-21, Final). The author wants clients to see features before connecting. Other fields are omitted from the diff, and both added lines were rejected.

```diff
   "description": "Booking server",
+  "tools": ["create_booking", "cancel_booking"],
+  "_meta": { "example.com/capabilities": ["tools", "prompts"] }
```

**Comment on `tools`.** Please remove this line. SEP-2127 deliberately keeps primitive definitions, meaning tools, resources and prompts, out of Server Cards. The set a server exposes can change with the authenticated user, the session, configuration, feature flags and deployment state, so a fixed file cannot be relied on to match it. Clients should call `tools/list`, `resources/list` and `prompts/list` under the logged-in user's identity, for which there is currently no viable replacement.

The SEP also names the cost of adding primitives too early: dynamic servers could be put at a disadvantage, and clients could be encouraged to trust information that may be wrong. It says a follow-on SEP should first settle prerequisites such as variant enumeration and clear consumer contracts.

**Comment on `_meta`.** Namespacing the key does not make this use acceptable. The `_meta` field carries non-standard metadata. It is not for advertising MCP capabilities or negotiated extension support, and it does not stand in for standardized capability or extension fields.

The initial card format has no such fields because capabilities and extensions are negotiated at runtime and can depend on the client, identity, configuration and deployment state. Clients still learn them through live protocol negotiation. A later revision can introduce the fields once it defines how static claims relate to runtime variants.

**Outcome.** Changes requested: drop both lines.